**Q: Plan: run all the old-config tasks this morning from my laptop, then the new config after lunch. Fair test of Claude API latency?**

It isn't. Latency varies with traffic load and time of day, so a morning batch and an afternoon batch differ for reasons unrelated to your change. A fair comparison meets these conditions:

- Both setups are timed within the same run.
- Both work through the same tasks.
- The requests are interleaved, so old and new alternate instead of running as two blocks.
- The client sees what production sees, and it is the same client for both. Use the laptop only if it meets that test.
- The prompt cache is warm.